**Q: One tool result dwarfs everything else in my Claude agent's context: a listing call that returns every record with every column. How should I reshape it?**

Whatever a tool returns enters Claude's context as input tokens, so make it return only what was requested. On the Claude API there are two design moves. First, replace the dump with a narrow accessor: `get_policy(claim_id)` fetches the one relevant policy, while `get_all_policies()` sends the whole set. Second, where a list tool is still needed, give it parameters named along the lines of `limit`, `fields` and `date_range`, so Claude can bound the row count, pick columns and restrict the period. Narrower tools can mean additional fetch turns, so check cost per completed task on your eval afterward.